**Q: Our Mac users say they can't pick any project folder in Claude Desktop, but Windows users are fine. We're on Claude for Government. What did I miss?**

Check the **Allowed workspace folders** list on the Config page. If it holds only Windows entries, Mac users are left with no allowed folder. There are two fixes: add a Mac path alongside the Windows ones, or add a path that starts with `~`. The `~` stands for each member's home folder on both Windows and Mac, so one entry such as `~/ClaudeWork` serves members on either system. Subfolders of the listed folder are included.